Profiling a dataset and asking a one-off question about data are handled by separate commands in Claude's Data plugin. To learn what shape a dataset has and what its quality is like, a user runs `/explore-data`. For an ad-hoc data question, the command to use is `/analyze`. Data is the marketplace plugin that makes Claude a data analyst collaborator.